Code that parses a freshly created end-customer record from the Claude API should be ready for `null` and empty values. Take an example creation for a `passthrough` company that supplies `reference_id` and `country` but no other details. Unset fields, including `name`, `entity_type`, `onboarded_at`, `account_status`, `name_hash` and `email_hash`, are returned as `null`, and four others look like this:

```json
{
  "metadata": {},
  "programs": {"cyber": null},
  "enforcement_status": "unrestricted",
  "enforcement_actions": []
}
```

These values are part of the object whose `type` is `user_profile`, returned by `POST /v1/user_profiles`.